# Code review: optional and null fields in compliance activities

This Python function summarizes records, parsed as dictionaries, from the Compliance API endpoint `GET /v1/compliance/activities`.

```python
def summarize(a):
    t = a.get("type")
    if t == "org_model_router_updated":
        return "router on" if a["enabled"] else "router off"
    if t == "org_model_default_updated":
        blocked = [m["api_name"] for m in a["model_access"] if not m["enabled"]]
        return f"default is {a['default_model']}, blocked: {blocked}"
    if t == "org_office_agents_otlp_settings_updated":
        return "endpoint saved" if a.get("otlp_endpoint_change") else "endpoint removed"
```

**Router branch.** For the model router in unified Chat and Cowork, `enabled` is false when the router is selected for the built-in Admin role (`enabled_for_admins`) or for the built-in Owner and Primary Owner roles (`enabled_for_owners`). The code prints "router off" in those cases. It should inspect both optional fields and read null as "selection not changed by this update".

**Default model branch.** `a["model_access"]` raises `KeyError` when no per-model overrides are configured, since the array is then absent. `default_model` is optional and names a model when `action` is set, so `action` (`"set"`, `"cleared"` or `"unspecified"`) needs checking first. The summary also drops `max_effort_level`, the highest effort level that members may select for a model when it is capped.

```python
overrides = a.get("model_access", [])
caps = {m["api_name"]: m.get("max_effort_level") for m in overrides}
model = a.get("default_model") if a["action"] == "set" else None
```

**OpenTelemetry branch.** A truthiness test gives wrong results for the Office agents export endpoint. Null means that the update did not modify the endpoint, while removal is the string `"cleared"`. `"set"` marks an endpoint saved where there was none, `"changed"` marks a saved endpoint replaced by a different value, and `"unspecified"` needs its own case. The endpoint value is never included, so there is no address to print.